**Q: Two teammates gave me two different lists of Bedrock models that can change effort mid-conversation. Who's wrong?**

Possibly neither, since Amazon Bedrock has two lists for per-message effort. That beta feature lets a `system` message set a new effort level for later turns of a Messages API conversation.

- **Amazon Bedrock:** Claude Fable 5.1, Claude Mythos 5.1 and Claude Opus 5.5.
- **Amazon Bedrock (`bedrock-runtime`, the InvokeModel API):** Claude Fable 5.2, Claude Mythos 5.2, Claude Fable 5.1, Claude Opus 5.6, Claude Opus 5.5 and Claude Sonnet 5.6.

The overlap is two models, Claude Fable 5.1 and Claude Opus 5.5. The longer list does not contain the shorter one, because Claude Mythos 5.1 is missing from `bedrock-runtime`. Ask each teammate which offering they call. Both need `mid-conversation-output-config-2026-07-01`, and on `bedrock-runtime` that value goes in the request body's `anthropic_beta` array.